Yuki manages engineering systems at a retailer and wants Claude Code to admit plugin catalogs from two places: the company's GitHub organization and its internal git server. Her first draft was keyed by catalog name, copied from the setting that registers catalogs.

The policy settings have a different shape. `strictKnownMarketplaces`, the allowlist, and `blockedMarketplaces`, the blocklist, are arrays of source objects, whereas `extraKnownMarketplaces` is a map from names. This allowlist admits one GitHub owner and one internal host:

```json
{
  "strictKnownMarketplaces": [
    { "source": "github", "repo": "your-org/*" },
    { "source": "hostPattern", "hostPattern": "^git\\.example\\.com$" }
  ]
}
```

The first entry uses the owner wildcard, which needs Claude Code v2.1.223 or later. The second is a regular expression tested against a source's host. Without a `{"source": "skills-dir"}` entry, the allowlist also stops skills-directory plugins from loading.